The network team at a regional library consortium has confirmed that its HTTP forward proxy is configured. Two developers paused new installs of an MCP tunnel in Claude Enterprise to wait for it. One was adding a second host to the catalog assistant's tunnel, and the other hadn't begun a first install. Both ask where to pick up.

Provided that neither setup has failed, each new install goes back to its own procedure. The first developer started with the steps to add a cluster or host, so she continues Add a host from where she stopped (Add a cluster works the same way).

The second follows Set up with Helm or Set up with Docker Compose from its start; had he already begun, he would resume where he left off. That setup procedure covers the remaining work, including revoking any setup token as soon as setup passes.